An admin deploys Claude for Word, yet users report that the add-in does not show up. This can happen in organizations where "Let users access the Office Store" has been disabled in the Microsoft 365 Admin Center. The way around it is to deploy from a file: download https://pivot.claude.ai/manifest-word.xml, store it somewhere secure, and use it for the deployment. That file is the custom manifest XML for the Word add-in.